**Q: We track our roadmap in Linear. When Claude Cowork synthesizes customer feedback, how do I get it to show which themes we've already planned for and which are news to us?**

Ask it to compare against your existing plan. In the prompt, include "flag which map to a Linear roadmap item versus net-new," where net-new means a theme with no matching roadmap item. The Voice of Customer brief then arrives already split in two. Themes that map to a Linear item validate what you planned, and the net-new themes show what the plan missed.